An amateur astronomy club's observing-plan script crashes with a missing-name error. A member pasted in a few lines meant to print a record of each Claude call, but the snippet came without its import block, and guessing the module paths failed.

Console tracing of Anthropic Python SDK calls uses OpenTelemetry and needs four import lines:

```python
from anthropic import Anthropic
from opentelemetry import trace
from opentelemetry.sdk.trace import TracerProvider
from opentelemetry.sdk.trace.export import ConsoleSpanExporter, SimpleSpanProcessor
```

`Anthropic` is the client. `trace` comes from the top-level `opentelemetry` package and supplies `set_tracer_provider`. `TracerProvider` lives in `opentelemetry.sdk.trace`, while the exporter and the processor both live one level deeper, in `opentelemetry.sdk.trace.export`. With those in place, the pasted lines run:

```python
provider = TracerProvider()
provider.add_span_processor(SimpleSpanProcessor(ConsoleSpanExporter()))
trace.set_tracer_provider(provider)

client = Anthropic()
```

The registration line has to execute before the first Claude call that should be traced, so the member keeps it near the top of the script.